Partnership teams and go-to-market teams that want Claude Skills already built for their kind of work can find a package aimed at them in the Claude marketplace. That package is the Crossbeam Skills plugin, whose page is claude.com/marketplace/plugins/crossbeam-skills. It bundles prepared skills that bring data about partners from Crossbeam into revenue work, and the marketplace listing names those two groups, partnership and go-to-market teams, as its audience.